**We have Enterprise Frontier Safeguards. Can we opt out of the Compliance API?**

*Hello! I'm fairly new to Claude Console. Our organization has Enterprise Frontier Safeguards, and nobody on my team calls the Compliance API, so I'd like to tidy up and disable it. Am I missing a setting?*

You haven't missed one. A Claude Console organization with Enterprise Frontier Safeguards can't turn off the Compliance API itself. Two features need it to stay on: Safety Cases and Access Transparency. In a linked Claude Console organization (one that sits under a Claude Enterprise parent organization), the **Compliance API** toggle on the Compliance page at `platform.claude.com/data-controls/compliance` appears locked on.

To take the matter further, ask your Anthropic account team or Anthropic support at https://support.claude.com.